# Worked example: from prompt to posted result with a personal connector

Priya has Google Calendar connected on her claude.ai account, which makes it a personal connector that Claude Tag can use for her own requests in Slack. Under **Tool permissions**, she has set the calendar tools that this task needs to **Always allow**. She posts in a channel:

```
@Claude find a free 30-minute slot on my calendar Thursday afternoon
```

**The prompt.** Claude replies in the thread with a prompt only Priya can see, and she chooses **Allow with review**.

**The work.** Claude doesn't return to ask about each tool. After a member allows a task, with either **Allow** or **Allow with review**, each tool's own permission governs what Claude does with it in the channel thread. Because Priya's tools are on **Always allow**, Claude uses them without asking her.

**The result.** **Allow with review** makes Claude hold every result, so Priya sees the proposed slot before anything posts to the channel. She approves it, and Claude posts it in the thread where she asked.

**Variation: she chooses Allow.** Claude uses the tools the same way, but handles the result differently. It checks the result for private or sensitive content. A flagged result waits for Priya's review, and an unflagged one posts directly.

**Variation: she changes her mind midway.** The thread contains a message where Claude says it's going to use her connectors. Priya selects **Stop** under that message to stop the task. Her teammates in the channel can't see the **Stop** button, since it appears only to her.